**Troubleshooting: a Claude Managed Agents session isn't doing anything**

This entry covers sessions in the Claude Managed Agents beta. A session is an agent instance within an environment, and events are the inputs a client sends to it.

**Symptom: the create call succeeded, but the agent never started.**
Check whether the create request included `initial_events`, the optional array of events sent at creation. Without it, creation only registers the session. A session is a state machine that tracks progress, and execution is driven by events, so nothing runs until one arrives. Send the session a user event, or supply the first event through `initial_events` when creating future sessions.

**Symptom: the session was working, then went idle.**
Look at the stop reason. If it is `budget_reached`, the session hit the spending cap in its `budget` object and paused. The budget of a session that has one can be changed or removed.

**Symptom: the cap was hit far earlier than planned.**
The usual suspect is the unit. `max_list_cost.amount` is a string of whole US cents, so `"500"` allows $5, not $500, and `"125"` allows $1.25. The API uses a string to keep floating-point rounding out of the value.

**Symptom: an uncapped session needs a limit.**
A budget can't be added to a session that was created without one. Create a new session and pass `budget` in that request.